A genealogy service built its family-tree researcher on Claude Mythos 5.1 through the Claude API, relying on API-written summaries of old findings while recent turns keep their reasoning. Management now proposes moving it to AWS, and the developer checks whether that behavior comes along.

It is not listed there. Compaction and preserved thinking, the beta feature that lets thinking blocks in turns kept after compaction stay valid, supports Claude Mythos 5.2 and Claude Mythos 5.1 on three platforms only: the Claude API, Claude Models on Google Cloud (Google managed) and Microsoft Foundry (hosted on Anthropic). Amazon Bedrock, Claude Platform on AWS and Microsoft Foundry (hosted on Azure) list neither Mythos model for it.

The team can stay on one of the three supporting platforms, or move and choose a model both AWS routes list, such as Claude Opus 5.5. The feature uses the Messages API and the `compact-2026-09-04` beta header.